**Q: Does the Compliance API activity feed log every file Claude moves through a connector, uploads and downloads alike?**

Don't treat it as a complete record. On Claude Enterprise plans with the Compliance API enabled, files that Claude sends to connected apps are usually recorded in the Compliance API's activity feed. Files that Claude saves from connected apps may not be recorded.

This applies to file transfers with connectors, a beta feature. On Enterprise plans, sending and saving are both off by default, and an Owner or Primary Owner can turn on one or both under Organization settings > Connectors.